An IT lead at a retail chain holds the Owner role in Claude Enterprise and plans to settle every rollout question himself over a weekend, including usage limits and how long data is kept.

Those two items are the ones that usually go to someone else. Of the five Claude Enterprise rollout decisions, two tend to escalate beyond the Owner:

- **Spend** (caps and escalation) lands with whoever commits the budget, such as a finance partner or the executive whose line item it is.
- **Visibility** (measurement and retention) lands with whoever answers for data risk, such as security, legal or compliance.

He stays involved in both. For Spend he brings proposed caps and the usage story behind them. For Visibility he brings the options, his recommendation and what each option costs to change.